**I copied a Claude Approvals rule that has `claude: comments` and an `advisory` line but no conditions. What are those choices doing?**

Take a rule like this in your policy file:

```yaml
rules:
  - purpose: "A change takes one person who isn't an author."
    paths: ["**"]
    verdict:
      claude: comments
      seats: [{ count: 1, from: [humans, "!pr/authors"] }]
    advisory: [claude/code_review]
```

Leaving out `if` and `override` means that no classifier's answer changes the rule. That's useful because a pull request's text can steer a classifier.

With `claude: comments`, Approvals doesn't post Claude's approval. Such an approving review could otherwise meet a GitHub branch rule that requires one approval.

The `advisory: [claude/code_review]` line keeps automatic Code Reviews.